**Review comments on a Claude Enterprise reporting integration under CMEK**

The plan under review describes a service for a Claude Enterprise organization that uses a customer-managed encryption key (CMEK), meaning its covered data is encrypted with its own key.

> "Treat any listed local session as having a readable transcript."

Change this. Compliance API local session transcripts, from sessions on users' machines, are under the customer's key. Metadata keeps listing when the key can't be used, but the messages endpoint then returns 503 Service Unavailable rather than content. Handle that status explicitly.

> "Group chat usage by custom skill name from the Claude Enterprise Analytics API."

This won't work. Analytics for skills and connectors leave out chat usage, including chat in the unified Claude experience (chat plus Cowork). Custom skill and plugin names become a placeholder, and custom connector names are hidden. The claude.ai dashboard has the same limits.

> "Label plugin versions and attestations as customer-key data."

Only partly right. Plugins API versions qualify: display name, description, version number, release notes, files and the list of components. For Security posture attestations, label the comments alone.

> "Claude Code goes through our proxy, so telemetry is covered."

It isn't. With a custom `ANTHROPIC_BASE_URL` for an LLM gateway or proxy, CMEK doesn't apply to Claude Code's operational telemetry. Turn it off with:

```bash
export DISABLE_TELEMETRY=1
```

> "Nothing else sits outside our key."

Remove this line. Among other exceptions, search terms sent in request URLs might be logged outside it, and Anthropic can preserve specific records in three narrow cases.